The "Typical Element Positions" table in the pitch-deck skill's PowerPoint XML reference (Pitch Agent plugin, anthropics/financial-services repository) gives X and Y coordinates for four slide elements. Values are in EMUs, the unit PowerPoint OOXML uses for position and size.

| Element | X | Y |
|---|---|---|
| Logo (top-right) | 10800000 | 200000 |
| Title | 342583 | 286603 |
| Subtitle | 402591 | 1767390 |
| Footer | 342583 | 6435334 |

The title and footer share the same X position. The reference's image insertion example uses the logo coordinates in its offset element:

```xml
<a:off x="10800000" y="200000"/>  <!-- Top-right position -->
```